**I'm new to Claude Managed Agents. Where do I tell it which URL to send webhooks to, and can I point it at my plain HTTP test server on port 8080?**

You register endpoints in the Claude Console, on the Webhooks page at `platform.claude.com/settings/webhooks?workspace=default`. Each endpoint belongs to one workspace, so use the workspace picker to select the workspace you want before creating it.

Your test server won't qualify as described. For Claude Managed Agents webhooks, which are in beta, the URL has to meet three conditions: it uses HTTPS, it is on port 443, and its hostname is publicly resolvable. Plain HTTP and port 8080 break the first two. Besides the URL, an endpoint has a list of event types that it receives and a signing secret generated when you create it.